**529 `overloaded_error` on a fallback credit retry**

A 529 `overloaded_error` with the message `fallback_credit_token: redemption temporarily unavailable` signals that the Claude API can't check the credit token right now. The other token errors in the fallback credit beta (`fallback-credit-2026-07-01`) are 400 `invalid_request_error` responses, so this one stands apart. Nothing in the request needs changing: send it again with the same token while the token's 5 minutes last. The SDK retries this status automatically.